**Annotated listing: the first `pptx` Agent Skill request in Go**

Agent Skills are loaded into a container on the Claude Messages API, and Anthropic's `pptx` skill produces presentations. The request below, written for the Anthropic Go SDK, asks `claude-opus-5-6` for three slides. Numbered comments match the notes.

```go
skills := []anthropic.SkillParams{ // (1)
    {Type: anthropic.SkillParamsTypeAnthropic, SkillID: "pptx", Version: anthropic.String("latest")},
}

response, err := client.Messages.New(ctx, anthropic.MessageNewParams{ // (2)
    Model:     "claude-opus-5-6",
    MaxTokens: 16000,
    Container: anthropic.MessageCreateParamsContainerUnion{ // (3)
        OfContainers: &anthropic.ContainerParams{Skills: skills},
    },
    Tools: []anthropic.ToolUnionParam{ // (4)
        {OfCodeExecutionTool20260521: &anthropic.CodeExecutionTool20260521Param{}},
    },
    Messages: []anthropic.MessageParam{ // (5)
        anthropic.NewUserMessage(anthropic.NewTextBlock("Create a 3-slide presentation on X")),
    },
})
if err != nil {
    log.Fatal(err)
}
```

1. Each skill is an `anthropic.SkillParams` value with three fields set: `Type`, `SkillID` and `Version`. Note the asymmetry: `"pptx"` is assigned directly, whereas `"latest"` passes through `anthropic.String`.
2. The call is the ordinary `client.Messages.New` with `anthropic.MessageNewParams`. The `Container` union is non-beta in both of its variants, `OfContainers` (used here) and `OfString` (a bare container id), so the beta namespace is unnecessary.
3. `OfContainers` takes a pointer to `anthropic.ContainerParams`, and the skills slice goes in its `Skills` field.
4. This block cannot be dropped. Skills depend on a code execution tool being declared in the same request, so the `Skills` list in `Container` always travels with an entry like this one in `Tools`.
5. The user message is plain text describing the deck; replace "X" with the topic.